**Two responses to overwritten Claude Tag settings, compared**

A data team's pipeline, meaning its scripts that call the Claude Tag API, turns Claude off in a finance channel. A colleague later turns Claude on there in claude.ai. With read-only mode off, the colleague's value wins and stays in place until the pipeline next sets it. The team has two ways to respond.

**Option A: set the values again more often.** Each run restores what the pipeline intended. Manual changes are still accepted, so between runs Claude follows whichever value a person last set.

**Option B: turn on Claude Tag read-only mode.** With this organization setting on, claude.ai refuses the colleague's change in the first place. The mode is meant for two situations: people's changes keep undoing what the pipeline set, or the organization wants changes to Claude's settings to pass through the pipeline. The data team is in the first situation.

Option B leaves one job for the pipeline. Some changes to Claude Tag Bundles, which grant Claude access to things such as repositories, are still allowed. The pipeline can check each Bundle's repositories, plugins, credentials, and domains against the values it set. That check finds some of the permitted changes, not all of them.

Both options depend on the Claude Tag API, a beta that is open only to Claude Enterprise organizations and uses the beta header `experimental-claude-tag-2026-10-21`.